An administrator may want Claude Code to keep using an MCP server's tools while refusing the skills that the server supplies. One managed value does this for every server except claude.ai connectors, whose skills remain in place. It also holds when several admin sources are deployed, since the skills stay off as soon as any of them carries it. The value is `true` on `disableDirectMcpSkills`:

```json
{ "disableDirectMcpSkills": true }
```